A solutions engineer plans to show a freshly built project tracker to an audience, but an empty app has bare boards, no one to assign work to and no history to display. She wonders whether she must type in fake content by hand.

For Canopy, the project management app specified in `prompts/canopy/BUILD_PLAN.md` of Anthropic's archived riv2025-long-horizon-coding-agent-demo repository, the plan tells the coding agent to create a seed data function, code that fills the app with sample records. The plan says this helps during development and for demos. The function generates 1-2 sample projects, 3-5 users for the assignee dropdown, and 10-15 issues per project with varied attributes. It also produces 2-3 sprints (past, current, future), several labels and components, some epics with linked child issues, and activity log entries.